An engineering manager is building a chat assistant and keeps running into the same tension: smarter answers take longer, and fast answers feel shallow. Before choosing a setup, he looks for a large company that has faced this choice and said how it came out.

Shopify is one. It runs Sidekick, its AI commerce assistant for merchants, on Anthropic's Claude through Google Cloud. Andrew McNamara, Vice-President & Head of Machine Learning at Shopify, gave his assessment in Anthropic's case study: "The reasoning capabilities are great and the trade-off between latency and quality is the perfect sweet spot for us." Latency here is the delay before a response arrives. The manager should read this as McNamara's judgment about Shopify's own use, where Sidekick has to reason through several steps and still respond within a conversation.